**A validation rule that expected a short ID**

Sanjay wrote a parser for agent session records and limited the environment field to a short identifier. Before using it on sessions from Amazon Bedrock, he checks what that field really holds and which folder the session treats as its working location.

In the example session returned by the beta Archive Session endpoint for Managed Agents on Amazon Bedrock, `environment_id` is a Bedrock AgentCore runtime ARN, the long colon-separated AWS resource name. The working folder appears in `working_directory`:

```json
"environment_id": "arn:aws:bedrock-agentcore:us-east-1:111122223333:runtime/example-sandbox-a1b2c3d4e5",
"working_directory": "/mnt/workspace"
```

Sanjay loosens his rule so that it accepts a value starting with `arn:aws:bedrock-agentcore:`, followed by the region, the account number and a `runtime/` name. He stores `working_directory` as a plain path, with `/mnt/workspace` as his test value.